**Bookkeeping for a server SDK author**

Kwame is adding webhook support to an MCP server SDK. His prototype stamped each outgoing event with its own upstream position, which would let a client skip an earlier event that was still being retried. The Model Context Protocol Events Extension (SEP-3415, created 2026-10-05, status Final) requires the body's `cursor` to be a watermark, meaning that everything at or before it has been acknowledged or abandoned.

The server computes it from its in-memory retry queue. For each active subscription it tracks the upstream position and acknowledgement status of in-flight events. It leaves `cursor_N` out of event N's payload until the events at positions before N have been acknowledged or given up on.

This state lives in memory and is scoped to the subscription's TTL (its granted lifetime). A restart loses it, and a client refresh rebuilds it. It remains per-subscription work that Kwame's SDK has to implement.